The team behind a homework-help app lets Claude run calculations in a sandbox to check students' math. They want to move to a newer release of that capability, and they have set aside a week to rewrite the code that displays results.

That rewrite is unnecessary if they are already on a current version of the Claude API's code execution tool, which runs Bash commands and file operations in a sandboxed container. The current versions are `code_execution_20250825`, `code_execution_20260120` and `code_execution_20260521`. Switching among them means editing the `type` string of the tool entry in the request:

```diff
- "type": "code_execution_20250825"
+ "type": "code_execution_20260521"
```

All three send back response blocks in the same documented format, so the app's display code can keep reading them. This applies to moves among the current versions only. Leaving the legacy `code_execution_20250522` does change the response types.